Suppose a Model Context Protocol (MCP) tool has spun up a VM and is waiting for user interaction when its server instance fails. If cookies were what kept the client on that instance, the state is gone and the tool call restarts from the beginning. That is a problem for a persistent tool like this one, though a restart doesn't necessarily matter for an ephemeral, stateless tool such as a weather app. Proposal SEP-2322 (created 2026-02-03) gave this lack of fault tolerance as a drawback of stateful load balancing.